**Q: Does the OpenShell prover rank its findings, so that low-severity ones still get auto-approved?**

It does not rank them. In NVIDIA OpenShell's policy advisor guide (v0.1.2), the prover is the gateway's automated check on proposed policy changes, and it answers four formal questions about each change: `link_local_reach`, `l7_bypass_credentialed`, `credential_reach_expansion` and `capability_expansion`. Each "yes" answer becomes its own categorical finding, and there is no severity grade attached. Any finding blocks auto-approval, so a single "yes" out of the four sends the proposal to `pending` for human review even when `proposal_approval_mode` is set to `auto`.